**Why an SDK agent picks up personal `~/.claude` settings**

If a Python Claude Agent SDK agent is loading your personal `~/.claude` settings when you never asked for them, check whether the options name any setting sources. From claude-agent-sdk 0.2 onward, the default is to load all of them, matching how interactive Claude Code behaves. To run in isolation from filesystem settings, give the `setting_sources` option of `ClaudeAgentOptions` an empty list:

```python
options = ClaudeAgentOptions(model="claude-opus-5-5", setting_sources=[])
```